Tool runner or manual loop is the choice behind every custom-tool agent on the Claude Messages API, and the tool runner (an SDK beta that automates calling Claude, running tools and returning results) is the recommended default. Three needs point to the manual agentic loop, where your code owns each step: human-in-the-loop approval, custom logging, and conditional execution. Async tools also require a hand-written loop, since the runner does not support them.